How can a product manager tell whether a chatbot used the company's article database when it replied? Lena wants an example of such an answer to compare with her team's prototype.

The Claude Cookbook's Claude and MongoDB RAG tutorial (March 6, 2024) prints one. RAG supplies retrieved documents to the model as context. The tutorial's Python code sends them to `claude-opus-5-5` in the user message:

```python
"content": "Answer this user query: "
+ query
+ " with the following context: "
+ search_result,
```

For the query "Give me the best tech stock to invest in and tell me why", the sample answer opens with "Based on the information provided in the article titles and descriptions". It names the article "Top 10 Technology Stocks to Buy in 2023 According to Ray Dalio" as its basis for picking Alibaba. The same title appears first among the printed retrieved articles, so Lena can match the claim to its article.